While building a weekly churn report for a subscription business, a developer triggers the recurring Claude Managed Agents job by hand to test the run notifications. The endpoint receives none of them and appears broken.

The endpoint may be fine. The webhooks `deployment_run.started`, `deployment_run.succeeded` and `deployment_run.failed` fire only for scheduled runs of a deployment. Manual runs emit no `deployment_run.*` events, so testing these handlers needs a run that the schedule starts.

Once events arrive, `data.deployment_run_id` links them. A run's `.succeeded` or `.failed` event carries the same value as its `.started` event, which makes it a good key for a run-history table. Events are not delivered in occurrence order, so the handler should accept a result before the matching start. Dedupe on the top-level `id` instead, since the run ID is shared between events.